**Q: So when a product-legal launch review spots something like COPPA, it just becomes a bullet under Regulatory?**

The skill says otherwise. In Anthropic's claude-for-legal repository, the launch-review skill has sector hints, which add sector-specific regimes on top of its base framework. If a hint fires and no dedicated base category covers it, Claude is told to insert it as a category of its own, for example "6a. Sector overlay — children / COPPA + CA AADC". It should not disappear into category 6, Regulatory, as an afterthought. The skill explains that the sector regime often supplies the controlling floor.